**Deciding which members an organization-owned Plugin is for**

Which members an organization-owned Plugin is for can be set through the Claude API, either for the entire organization or for a single RBAC (role-based access control) Group. A `POST` to the `{target}` path sets or changes that choice, and a `DELETE` to the same path removes the Plugin's own setting. A `GET` lists the existing ones, starting with the most recently created.

```http
POST /v1/organizations/plugins/{plugin_id}/installation_settings/{target}
DELETE /v1/organizations/plugins/{plugin_id}/installation_settings/{target}
GET /v1/organizations/plugins/{plugin_id}/installation_settings
```

The beta API reference calls these a Plugin's installation settings.